**Briefing: three recurring problems in helical de novo binder panels**

The Binder Gauntlet back-tests page (`binder-gauntlet/backtests.md`, in Anthropic's anthropics/life-sciences repository) singles out three developability issues that recur in panels of helical de novo binders.

*No Trp or Tyr.* De novo helical designs often contain neither residue, and routine concentration measurement by absorbance at 280 nm (A280) then does not work. Every protein in the page's public reference panel has at least one of the two.

*Labile Asn/Asp motifs in the interface.* These are Asn-Gly, Asn-Ser, Asp-Gly and Asp-Ser sites. A design that places one in its predicted binding interface carries a modification risk that touches binding.

*Alanine-heavy stretches.* Such stretches read as hydrophobic on sequence scales. The Kyte–Doolittle scale counts alanine as hydrophobic and the page's surface measures do not, so a design can exceed every reference on a sequence score while its hydrophobic surface sits inside the range.

**Why timing matters.** The page says these three items "cost a redesign when found at the end and nothing when found at round one". For that reason the Binder Gauntlet guide places the checks for them inside the design loop.

**How this is done in a session.** The `binder-gauntlet` skill comes with the guide, and the guide's instruction to Claude is to run the skill's cheap checks at each selection round as well as at the end. Under that instruction, a sequence lacking Trp and Tyr is checked in the first round, when adding one is trivial, and is not left to be discovered at expression.